**Notification values left behind by older Claude Code versions**

A notification preference that an older version of Claude Code left in `~/.claude.json`, the global config file, is still read. This happens in addition to the regular settings files such as `~/.claude/settings.json` and `.claude/settings.json`. Two keys treated this way are the one for phone pushes about waiting prompts and questions, `inputNeededNotifEnabled`, and the one shown in `/config` as **Local notifications**, `preferredNotifChannel`.